**A draft that doesn't sound like its author**

Ken directs sales for an equipment leasing company. The deal review that Claude Cowork drafted is useful, but it doesn't read like the ones he writes, and he checks every line equally because he can't tell where the shaky parts are.

Two habits produce a better draft in Claude Cowork. First, Ken drops an example he likes into the working folder, the folder Cowork reads from, and Cowork matches its structure and voice. A review he was proud of last quarter serves well.

Second, he adds one instruction to his prompt:

```
flag anything you're not confident about
```

The flags tell him where to look first when he reviews the draft.